Omar manages a property-letting office and wants maintenance emails sorted automatically. A friend recommended one Claude model, a colleague swears by another, and neither has seen Omar's prompt. An eval settles the question by measurement. It is a set of cases, each pairing an input with the answer a person wrote beforehand.

1. Set an accuracy floor, the share of cases a model must get right, based on what one wrong answer would cost. The costlier the error, the higher the floor.
2. Run every Claude model on the same cases with the same prompt.
3. Drop any model that doesn't clear the floor.
4. Work out each call's cost from the token counts in the Messages API response's `usage` block, add the calls up, and divide by the tasks the model completed.
5. Among the remaining candidates, pick the lowest cost per completed task.